The client communication log (`log.md`) in the Claude for Law School Clinics plugin, published as `legal-clinic` in Anthropic's anthropics/claude-for-legal repository, is append-only. Past entries are never edited. If something was wrong or needs clarification, a new entry is added that references the old one. The `client-comms/` README gives the reason: the record of what was said and when is part of the client file, and "rewriting history defeats the purpose."